`anthropic` is the pip package name of the Anthropic Python SDK, the library for calling the Claude API from Python applications. The SDK requires Python 3.10 or later, so an environment on an earlier interpreter needs an upgrade first. The base package is installed with a single command:

```bash
pip install anthropic
```